Four requests landed in one ticket for Malik, who builds internal dashboards at a podcast hosting company. He assumed one reporting endpoint would answer all of them, but Anthropic divides organization reporting among separate APIs:

| Request | API |
| --- | --- |
| Claude Code sessions, code changes, tool usage | Claude Code Analytics API |
| Token usage and costs | Usage and Cost Analytics API |
| Engagement, adoption, and cost data | Claude Enterprise Analytics API |
| Audit and compliance data | Compliance API |

Credentials differ too. The Claude Code Analytics API, for Claude Platform organizations, takes a Console Admin API key. The Claude Enterprise Analytics API, for Claude Enterprise organizations, takes an Analytics API key from claude.ai and cannot be called with the Console key. The Compliance API uses its own key types. Malik's company uses both Claude Platform and Claude Enterprise, so it can provision both analytics keys, and he splits the ticket by API.